**Claude Ship Admin permission and PR Steward setup**

The Claude Ship Admin permission lets a person set up PR Steward, the Claude feature that pushes fixes to GitHub pull requests, but some steps still need an Owner of the Claude organization. Before starting, a person with only this permission asks an Owner to add usage credits and turn on the GitHub connector. During setup, the same person asks that Owner to set the monthly spend limit and, if PR Steward needs a build environment, to choose one.